A client of Alter Domus has heard that the fund administrator uses AI internally and asks her relationship manager whether any of it will reach her directly. At the time of Anthropic's case study, Alter Domus was taking its Claude-based service to clients in two forms: an AI assistant that lets clients ask questions of their own fund data, and a tool that reads and routes incoming client email. The company also planned to begin piloting, in Q4 2026, agents that start process steps on schedule and escalate the exceptions. Each product sits on the same platform, and the stated aim throughout is to shorten the distance between receiving information and acting on it.